**Self-check: four true-or-false statements about refresh failures in Sign in with Claude**

These statements concern apps that use Sign in with Claude (beta) and keep refresh tokens. A sign-in connection is the lasting link created when a user approves offline access, which lets the app keep its access and get new ID tokens without another sign-in.

**1. "Anthropic alerts my app when a user's connection ends."**
False. No notification is sent. The app needs a handler for `invalid_grant`, the error that its next refresh returns.

**2. "`invalid_grant` proves that the user unlinked my app."**
False. Unlinking is only one explanation. The user may have clicked **Log out of all devices** on claude.ai, or the refresh token may have expired or been replaced.

**3. "An out-of-date token in my own database can cause the same error as an unlink."**
True. A later sign-in with offline access ends the earlier tokens, which is why an app should store only the user's newest refresh token. Presenting a replaced token yields `invalid_grant`, and so does presenting an expired one. The code alone can't separate these cases from an unlinked connection.

**4. "My phone and desktop clients each hold their own tokens, so each should launch a new sign-in automatically on `invalid_grant`."**
False. The user does need to sign in again with offline access, but that sign-in ends the tokens on their other devices. An automatic sign-in on the phone would cut off the desktop client without the user having chosen it. An app with per-device tokens should treat the user as signed out and let them begin the sign-in.